**Project document metadata in the Claude API compliance endpoints**

Among the compliance endpoints of the Claude API is Get project document metadata, called as `GET /v1/compliance/apps/projects/documents/{document_id}/metadata`. It describes one project document and leaves the content body out of the response.

A successful response carries eight fields: `id`, `claude_project_id`, `created_at`, `filename`, `md5`, `mime_type`, `size_bytes` and `user`. They fall into three groups.

The first group identifies and places the document. The `id` field is the project document identifier, a tagged ID. The `claude_project_id` field names the project that the document belongs to. The `filename` field gives the document's filename, and `created_at` is its creation timestamp in date-time format, such as `2019-12-27T18:11:19.117Z`.

A second group characterizes the content without including it. Here `md5` is a hash of the content and `size_bytes` is its size. The `mime_type` field is the MIME type of the content, meaning the label for its format, and its value is always `text/plain`.

The last field, `user`, identifies the person who created the document. When present, it is an object with the creator's `id` (a tagged user ID) and `email_address`:

```json
"user": {
  "id": "user_01WxYzAbCdEfGhJkMnPqRsTu",
  "email_address": "jane.doe@example.com"
}
```

Two situations make `user` null instead of an object. One is that the creator's account has been deleted. The other is that the creator is no longer a member of an organization that the API key may read.